A draft request in a veterinary clinic's scheduling repo contains a name and a cron line, followed by the comment "what else?". The developer wants an agent to look over the next day's appointments each evening and needs to know which fields are missing.

For a scheduled deployment in Claude Managed Agents, a beta feature (`managed-agents-2026-04-01`) that creates a session on each cron firing, `agent` and `environment_id` are required and take the same shapes as in `sessions.create`. The `initial_events` list must also hold at least one starting event, either a `user.message` or a `user.define_outcome`. With the Python SDK:

```python
deployment = client.beta.deployments.create(
    name="Evening appointment review",
    agent=agent.id,
    environment_id=environment.id,
    async_tools={"type": "enabled"},
    initial_events=[
        {
            "type": "user.message",
            "content": [{"type": "text", "text": "Look over tomorrow's appointments."}],
        },
    ],
    schedule={
        "type": "cron",
        "expression": "0 19 * * *",
        "timezone": "America/Los_Angeles",
    },
)
```